**Matching a stalled connector sign-up to its header**

Two symptoms in Claude's beta connector sign-up flow point to browser-facing configuration on your server. A browser that goes nowhere after a form post suggests a blocked redirect; allow both the origin of Claude's `redirect_uri` and `https://auth.claude.com` in the Content Security Policy's `form-action` directive. A person who returns to your server only to find Claude's request lost suggests an overly tight session cookie; replace `SameSite=Strict` with `SameSite=Lax`.